**Q: Context editing and compaction are two names for Claude summarizing old messages, correct?**

Not quite. Context editing, a Messages API feature, clears selected content from the history as the conversation grows, for example old tool results or old thinking blocks. Summarizing is what compaction does, and it comes in two forms that differ in who starts it.

Threshold compaction is automatic. Once a conversation reaches a token threshold, the API summarizes the older context inside the request.

On-demand compaction, in the Messages API, waits for your application to ask. Claude then writes a summary that replaces the earlier messages.

So pick context editing to drop stale items, threshold compaction to let the API decide by token count, and on-demand compaction to choose the moment yourself.